Each of these scope combinations fails in a pushed authorization request for a Claude Platform Linked billing app (beta):

```
org:billing_attribution billing:attribution
org:billing_attribution offline_access
```

In both lines, the deprecated scope `org:billing_attribution` sits beside a scope that it can't be combined with. Send the deprecated scope with no other scope, or ask for `billing:attribution offline_access` without it once the app has those permissions turned on and a default workspace. A request that mixes them is refused with `invalid_scope`.